**503 with `retry-after`, yet the code resent immediately**

*The token endpoint gave a 503, header present, body without a `type`. The Linked billing refresher fired again at once. Why not wait?*

A `503` counts as a refusal only when it carries both marks: the `retry-after` header and top-level `"type": "error"`. Any other `5xx` in a Linked billing refresh (Claude Platform OAuth, in beta) can follow a refresh that took effect, so `is_lost()` in the Python sample returns True:

```python
refused = (
    response.status_code == 503
    and error_body(response).get("type") == "error"
    and "retry-after" in response.headers
)
return not refused
```

`error_body()` parses the JSON body. A lost response, like a transport error after the request went out, gets one immediate resend of the same request, provided the 4-second deadline hasn't passed. Waiting is risky, since a replaced token arriving after 30 seconds ends the connection.